**Rewriting clinic: three drafts of `instructions` for one dream**

A recipe-planning agent in Claude Managed Agents needs its memory store consolidated. The tool is a dream (research preview on the Claude API), a job that reads the store plus earlier session transcripts and synthesizes a new store. The optional `instructions` field, spelled `Instructions` in C# and Go, steers that synthesis at every stage: what is read closely, what is merged or dropped, and how the output store is structured.

*Draft 1:* "Change the sentence about dinner time to say 7 p.m." This will generally produce no change. The pipeline is a synthesis pass over its inputs and does not act as an editor on the store's text.

*Draft 2:* "Fix the count in the pantry section." The same problem applies, since the directive targets a specific line.

*Draft 3:* "Focus on lasting cuisine preferences; ignore one-off substitutions. Keep the list of favorite recipes unchanged. Group entries by meal." This one suits the field. It names a focus area, content to preserve and a convention for the whole store.

In Python, draft 3 goes into `client.beta.dreams.create()` together with two typed inputs and a model:

```python
dream = client.beta.dreams.create(
    inputs=[
        {"type": "memory_store", "memory_store_id": store_id},
        {"type": "sessions", "session_ids": [session_a, session_b]},
    ],
    model="claude-opus-5-6",
    instructions=(
        "Focus on lasting cuisine preferences; ignore one-off substitutions. "
        "Keep the list of favorite recipes unchanged. Group entries by meal."
    ),
)
```

The dinner time and the pantry count still need correcting. Those are targeted edits to individual memories, and they are made after the dream, directly on the output store, through the Memory Stores API.